Interleaved thinking on Claude Platform on AWS lets Claude reason between tool calls in both the Messages API and Managed Agents. It is available for Claude Fable 5.2, 5.1 and 5; Claude Opus 5.6, 5.5, 5, 4.8, 4.7 and 4.6; Claude Sonnet 5.6, 5.5, 5 and 4.6; and Claude Haiku 5.5. No Mythos model is listed for this platform. Claude Opus 4.5 and Claude Haiku 4.5 have the feature in beta through the Messages API, only with the deprecated extended thinking.